A self-hosted Claude Managed Agents worker (beta) can stall after claiming a work item and before acknowledging it. In healthy operation few items sit in that state, since acknowledgment by the worker helpers comes ahead of processing. To catch the stall, watch the environment's work queue statistics and alert when the count of claimed but unacknowledged items remains above zero over time. That count is the `pending` field.